A person should be able to refuse when a Model Context Protocol (MCP) server asks the client's language model for a generation. The application should show the request in an interface that is easy and intuitive to review, allow the prompt to be read and edited before sending, and display the model's response for review before it is delivered. These **SHOULD**-level recommendations exist for trust, safety and security, and they apply to MCP Sampling, a feature deprecated in protocol version `2026-07-28`.